**Can Claude Platform customers now bring their own encryption key, or is that still in some kind of preview?**

It has reached general availability. Anthropic announced in the Claude changelog that customer-managed encryption keys, abbreviated CMEK, are generally available on the Claude Platform. An eligible organization can use the feature to encrypt certain stored data with a key that the organization itself controls. Two qualifiers in that announcement matter. The feature is for eligible Claude Platform organizations, and access comes through the Anthropic account team. It also applies to certain stored data, so the changelog does not claim that everything an organization stores is covered.